**Q: Multiagent session hit its cap, but one thread kept working for a bit. Bug?**

That's expected in Claude Managed Agents (beta). A session budget is a hard cap on the session's list cost, meaning its consumption priced at public list rates, and a multiagent session shares that one cap across all its threads. The threads don't stop in lockstep. Each pauses independently as the shared cap is reached, so you can see one thread paused at `budget_reached` while another is still completing the model request it already had in flight.

The platform stops issuing new model requests at the cap but lets in-flight ones finish, which is also why the final list cost can land a fraction past the budget.